A Python program that needs a very long technical manual from Claude Opus 5.5 builds one batch request with `max_tokens=300_000`. It takes `MessageCreateParamsNonStreaming` from `anthropic.types.beta.message_create_params` and `Request` from `anthropic.types.beta.messages.batch_create_params`, then submits through the beta client.

```python
import anthropic
from anthropic.types.beta.message_create_params import MessageCreateParamsNonStreaming
from anthropic.types.beta.messages.batch_create_params import Request

client = anthropic.Anthropic()

request = Request(
    custom_id="database-manual",
    params=MessageCreateParamsNonStreaming(
        model="claude-opus-5-5",
        max_tokens=300_000,
        messages=[{"role": "user", "content": "Write a complete manual on database design."}],
    ),
)

message_batch = client.beta.messages.batches.create(
    betas=["output-300k-2026-03-24"],
    requests=[request],
)
```

What allows a cap above 128,000 here is the `output-300k-2026-03-24` value in `betas`, which turns on extended output (beta), available only on the Message Batches API.